**When is a `*` actually justified in an Anthropic federation rule for Idira SWA?**

Only when part of the workload's SPIFFE ID changes. The SPIFFE ID is the identity that Idira Secure Workload Access (SWA) assigns to a workload, and the Workload Identity Federation rule compares it against `subject_prefix`. If the ID is stable, write it out in full so that the rule is as narrow as it can be and gives access to that workload only:

```json
"match": {
  "subject_prefix": "spiffe://prod.example.com/k8s-nodegroup/ns/my-namespace/sa/my-service-account",
  "audience": "https://api.anthropic.com"
}
```

This example follows the default Kubernetes template, `spiffe://<trust-domain>/<node-group>/ns/<namespace>/sa/<service-account>`. Fill in your own values, and reach for a wildcard only if some portion of the resulting ID varies.